Claude Managed Agents offers three hosting options. Cloud sandboxes, the default, leave the sandboxes, the service and the model with Anthropic. Self-hosted sandboxes put the sandboxes, where tools run, on your infrastructure, and Anthropic keeps the service and the model. Self-hosted Managed Agents gives you both the sandboxes and the service (the API, agent loop and storage), with the model at Anthropic or at a provider that you choose.